The `release` value in the `cma-server` chart for self-hosted Claude Managed Agents records the version you used as the image tag. It goes at the top level of `cma-server-values.yaml`:

```yaml
release: 1.2.3
```

Replace `1.2.3` with your own version. Leaving the line out doesn't stop `helm install` from working on Kubernetes, but the chart then refuses every later `helm upgrade`, including one that changes nothing but a setting.